**Usage analytics: viewing permission by plan**

Usage analytics can be viewed by different roles depending on the Claude plan. On Enterprise plans, Admins, Owners and the Primary Owner have the permission. On Team plans, it is limited to Owners and the Primary Owner. The Admin role is therefore the point of difference between the plans, while the User role cannot view usage analytics on either.